# Reading a logged browser use response, field by field

A logged Messages API response shows what Claude wants your browser to do. The excerpt below comes from `claude-opus-5-6` with the browser use tool (`browser_toolset_20260801`) enabled, after the prompt "Open example.com/docs and tell me how to get started."

```json
{
  "content": [
    {
      "type": "text",
      "text": "I'll open the documentation and read the page to find the getting-started instructions."
    },
    {
      "type": "tool_use",
      "id": "toolu_01NRLabsLyVHZPKxbKvkfSMn",
      "name": "navigate",
      "toolset_name": "browser",
      "input": { "url": "https://example.com/docs" }
    },
    {
      "type": "tool_use",
      "id": "toolu_01UvHU5cDyTZ2vXKf5wCkPqR",
      "name": "read_page",
      "toolset_name": "browser",
      "input": { "filter": "interactive" }
    }
  ],
  "stop_reason": "tool_use"
}
```

Begin at the bottom. A `stop_reason` of `"tool_use"` signals that the turn contains calls awaiting results.

The first content block is plain text. A text block can come ahead of the calls, so code that assumes the first block is a call will misread this turn.

Two `tool_use` blocks follow. In each, `name` identifies a member tool, one of the individual actions in the toolset, and `"toolset_name": "browser"` marks the call as belonging to browser use. A single response may hold one such block or several.

Position in the array sets the running order. The executor, meaning the part of your application that drives the browser and produces tool results, performs `navigate` and then `read_page`.

The next log entry should be your own `user` message, carrying one `tool_result` per call with `toolset_name` repeated on each. Look in the `navigate` result for a `browser_state` block: its `tabs` array reports the loaded tab through `tab_id`, `title`, `url`, and `active`.